**`SameSite` and `form-action`: two server settings for Claude sign-up**

`SameSite` and `form-action` can each break sign-up from your connector, a beta Claude feature.

- `SameSite=Strict` on the session cookie can mean that Claude's request is missing when the person comes back. Set it to `SameSite=Lax`.
- A `form-action` directive in your Content Security Policy can block the redirect after a form post, so the browser remains on your page. Add `https://auth.claude.com` and the origin of Claude's `redirect_uri` to the directive.